**Q: I expected the toolset in the response to echo my one-field `tools` entry. What are the extra `configs` and `default_config` fields?**

Create Agent (`POST /v1/agents`, in the Claude API's Managed Agents beta, sent with `anthropic-beta: managed-agents-2026-04-01`) returns the `agent_toolset_20260401` toolset in a fuller form. `configs` is an array of per-tool configurations, and `default_config` is the resolved default configuration for the agent tools. A sample response shows:

```json
"tools": [
  {
    "configs": [],
    "default_config": {
      "enabled": true,
      "permission_policy": {"type": "always_ask"}
    },
    "type": "agent_toolset_20260401"
  }
]
```

Here `configs` is empty, while `default_config` has `enabled` set to `true` and a `permission_policy` of type `always_ask`. Those are the sample's values, so read the resolved settings from your own response.